An HR director plans to add several legal plugins over the next month and dreads explaining to each one that she isn't a lawyer. The `cold-start-interview` skill of the `legal-builder-hub` plugin (anthropics/claude-for-legal) is designed so she answers once. Its opening stage, Part 0, asks who uses the plugin and checks which connectors work, then writes the results to the plugin config at `~/.claude/plugins/config/claude-for-legal/legal-builder-hub/CLAUDE.md` under two headings:

```markdown
## Who's using this
## Available integrations
```

Her answer becomes the Role signal, which is carried across every plugin she installs. Plugins added afterward can read the role from `## Who's using this` instead of re-asking. Skills that have a non-lawyer mode read it from there too, and the `recommend` and `qa` outputs are structured for non-lawyer readers when appropriate.